Microsoft Foundry (hosted on Anthropic), Claude Models on Google Cloud (Anthropic managed) and Claude Models on Google Cloud (Google managed) match the Claude API's model coverage for per-message effort. That beta Messages API feature changes the effort level mid-conversation with a `system` message. All three support Claude Fable 5.2, Claude Mythos 5.2, Claude Fable 5.1, Claude Mythos 5.1, Claude Opus 5.6, Claude Opus 5.5, Claude Opus 5, Claude Sonnet 5.6, Claude Sonnet 5.5 and Claude Haiku 5.5.